**How long does a cached prompt survive in Claude Managed Agents, and is there anywhere I can check that the cache is doing something?**

Five minutes is the default lifetime of a prompt cache entry in Managed Agents. Prompt caching reuses an already processed prompt prefix to reduce processing time and cost, and in Managed Agents it is always on, so you have nothing to enable first.

To see it working, look at the session's usage. Both kinds of cache activity appear there: cache writes, where content is put into the cache, and cache reads, where content is retrieved from it. Prompt caching in Managed Agents is in Beta and is listed for all models on the Claude API, Claude Platform on AWS, and Claude Models on Google Cloud (Anthropic managed).